# Troubleshooting: a linked bank stops working in Claude's Personal Finance

**Applies to:** Personal Finance, in beta on Pro, Max, and Ultra plans in the US, which reads the bank accounts you link to Claude through Plaid.

The fix depends on what the page shows. To see your banks, click the three-dot menu ("...") at the top of the Personal Finance page and choose "Manage linked accounts" (web and Claude Desktop), or tap the gear icon (iOS and Android).

**"Sign-in expired" or "Claude's access to this bank has ended."**
Banks sometimes cut off Claude's access. Select "Sign in again" on the bank, and use the bank login you originally linked it with. Success shows "Claude can read [bank] again," and your dashboard is unchanged.

**"Claude can't read this bank."**
Leave the bank linked for now, and create a fresh link with "Link another account." If Claude asks what to do, pick "Switch to the new link," which replaces the old sign-in. Pick "Keep both" if switching isn't offered. Should the old entry remain in the list afterward, unlink it at that point. The order reverses in one case only: if you already have 16 banks, which is the limit, unlink this bank first and then link it again.

**Transactions are missing.**
A newly linked bank can need a few minutes to sync. When the bank wants a new sign-in, select "Sign in again." If a day has passed since linking and nothing has loaded, either wait for the bank or link it again, choosing "Switch to the new link" if Claude asks.